**How to start a run of `/ip-legal:fto-triage`**

The `fto-triage` skill belongs to the `ip-legal` plugin in Anthropic's claude-for-legal repository. It produces a first look at potentially blocking patents, not a freedom-to-operate opinion.

**1. Configure the practice profile.** The skill's first instruction to Claude is to read this file:

```
~/.claude/plugins/config/claude-for-legal/ip-legal/CLAUDE.md
```

If the file contains `[PLACEHOLDER]`, the instruction is to stop and send you to `/ip-legal:cold-start-interview`, the interview that writes the profile.

**2. Invoke the skill.** Describe the product, process or feature and the jurisdictions, as in the skill's own example:

```
/ip-legal:fto-triage "an on-device speech recognition model for consumer wearables, US launch first"
```

You can also give just the subject, or no argument at all, and the skill asks for the details:

```
/ip-legal:fto-triage
```

**3. Choose a matter if asked.** Matter workspaces, which keep a separate folder per matter, are disabled by default for in-house users. If they are enabled and no matter is active, you are asked to run `/ip-legal:matter-workspace switch <slug>` or say `practice-level`. Matter outputs go to `~/.claude/plugins/config/claude-for-legal/ip-legal/matters/<matter-slug>/`, and the skill forbids reading another matter's files unless `Cross-matter context` is `on`. Patent FTO matters are particularly common candidates for clean-team or heightened confidentiality, and the skill respects the marking in `matter.md`.

**4. Answer the intake.** It covers the product or process, technical detail, jurisdictions, known patents and timing.

**5. Check whether a search ran.** A preliminary patent search runs only if a connector is available, either Solve Intelligence Patents or another patent-research MCP. Without one, the output says so and the triage proceeds with the patents you supplied.